**Our ingestion service uploads documents to Claude, and a separate worker with a different API key needs to use them. Do we have to share the files somehow?**

Not if both keys work in the same workspace. Files API files are scoped to the workspace they were uploaded in, and any request in that workspace can reference them by `file_id`. Files aren't tied to an end user, conversation or session. That openness is also the risk: whoever controls the ID in a request can point it at any file in the workspace. Never accept file IDs from untrusted sources. If some files must stay separate, keep them in their own workspace and access them only with keys scoped to it.